How much committed capacity does a generated reply use on the Claude API? In nearly every case, exactly its length: 2,000 output tokens draw down 2,000 tokens. The figure becomes 2,200 only when two conditions meet, namely that the model is Claude 4.6 or later and the request specifies US-only inference through `inference_geo: "us"`. These are the output burndown rates, 1 and 1.1 tokens per token, for Priority Tier, the legacy service tier restricted to organizations that already have a commitment.